**What file write errors mean under Claude Code Bash sandboxing**

`Read-only file system`, `Device or resource busy`, and `Operation not permitted` are messages that can appear when a shell command run by Claude tries to write a file while Claude Code has Bash sandboxing enabled. The sandbox limits where these commands may write. The target may lie outside the folders that the sandbox permits writes to, called the writable folders, or it may be a file such as `.git/config`, which the sandbox treats as a protected path.